**Where `2026-10-21` goes when deleting a spend limit**

The value `2026-10-21` appears in the Claude API reference's sample request for deleting a spend limit, where it is sent as a header string. The header is `anthropic-version`, so the full line reads `anthropic-version: 2026-10-21`. Delete Spend Limit, the beta organization endpoint at `DELETE /v1/organizations/spend_limits/{spend_limit_id}`, lists this header as an optional string, which means a request to the endpoint is not required to carry it.